A brewery's batch planner has functions that total ingredient weights and others that describe cellar conditions as a record with several fields. The developer wonders how to hand a raw number or a hash back to Claude.

With the tool runner (beta), the SDK helper that executes Claude's tool calls, numbers and structured data are encoded as a string first. A returned string becomes a single text content block. Each language has its own conversion.

Java wraps the text:

```java
input -> BetaToolResultBlockParam.Content.ofString(String.valueOf(input.a + input.b))
```

PHP casts a number or encodes an array:

```php
run: fn (array $input): string => (string) ($input['a'] + $input['b']),
run: fn (array $input): string => json_encode(['temperature' => '20°C']),
```

Ruby calls `.to_s` or generates JSON:

```ruby
(input.a + input.b).to_s
JSON.generate({temperature: "20°C"})
```

Depending on the SDK's tool signature, a tool can instead return content blocks (text, image or document) for multimodal results.